**Q: What makes a main objective and endpoint acceptable under Anthropic's clinical-trial-protocol skill?**

Under this skill from the anthropics/healthcare repository, the primary objective is stated as a clear hypothesis. The pattern it offers is "To evaluate the efficacy of [intervention] compared to [control] in [population]".

The primary endpoint, meaning the measurement attached to that objective, must be specific, measurable, clinically meaningful and regulatory-acceptable. The skill's example is "Mean change from baseline in [measure] at Week 24". Claude is also told to explain why the endpoint is appropriate, citing similar trials, FDA guidance gathered in the skill's Step 1 research, and clinical meaningfulness. All of this occupies a single row of the objectives and endpoints table.